"The layout is confusing" is the kind of comment to avoid, and "The CTA competes with the navigation" is the specific version to give instead. Specificity is one of five rules. The other four are to tie each point to design principles or user needs, to propose alternatives and not only name problems, to note what works, and to fit the feedback to the stage, because early exploration and final polish call for different comments. Anthropic lists them under "How to Give Feedback" in the design-critique skill of its Design plugin, in anthropics/knowledge-work-plugins.